For an authoritative mapping from an instrument's fields to the Allotrope Simple Model (ASM), the Bio-Research plugin's instrument-data-to-allotrope skill points beyond its own tables. Its field classification guide says to consult the parser source code for the specific instrument. The guide's Vi-CELL BLU table, for example, comes from `allotropy/parsers/beckman_vi_cell_blu/vi_cell_blu_structure.py`. The common mappings it lists are derived from the Benchling allotropy library, hosted on GitHub as Benchling-Open-Source/allotropy.